A delivery rider who borrowed from Bajaj Finance to buy his scooter wants to know where his loan stands, but between orders he has no patience for opening the lender's app or website and finding the right screen.

The Bajaj Finance connector, listed in the Claude marketplace, lets him ask Claude instead. It links Claude to his Bajaj Finance account so that he can check his loans, his dues and his EMI Network Card in plain language, without logging into the Bajaj Finance app or website. An EMI is the instalment he pays on the loan. He chooses Add to Claude on the listing, signs in securely with his registered mobile number, and types his question in ordinary words. The connector only retrieves information, so it cannot pay the instalment for him.